`get_account_balance`, `get_account_list` and `get_account_positions` are the names of three account tools in the Webull plugin for Claude. Webull's listing in the Claude marketplace shows them among the plugin's tools. The same listing says that a user who connects a Webull account to Claude can ask about account balances and positions through natural conversation.

```
get_account_balance
get_account_list
get_account_positions
```